An IT administrator has just linked his factory's business system to Claude and wonders whether he will now be asked to export the parts list by hand anyway.

He should not be. In the Claude for Manufacturing plugin, the `onboarding` skill runs its bulk document intake (Step 2) after Step 1 on purpose. By then the live connectors are known, so the request list never asks for a document that a connector already covers. Nobody uploads a part master when the ERP, either NetSuite or Infor M3, is connected.

Each line that a live connector covers is tagged in this form:

```
(skip — <system> is connected)
```

With NetSuite live, for example, he would see `Part master / routing export (skip — NetSuite is connected)`. The tags are generated line by line from Step 1's results and never come from a fixed list.